The `tool_result` block is the Claude API's container for the output of a client tool, meaning a tool that your own code runs. It goes in the `content` array of a message whose role is `user`. Some other APIs set tool use apart with special roles like `tool` or `function`, but the Claude API integrates tools into its ordinary `user` and `assistant` messages.

```json
{
  "role": "user",
  "content": [
    {
      "type": "tool_result",
      "tool_use_id": "toolu_01A09q90qw90lq917835lq9",
      "content": "15 degrees"
    }
  ]
}
```